**Putting one environment's sandboxes on a Kubernetes cluster**

To run an environment's sandboxes on Kubernetes with the recipe in Anthropic's anthropics/anthropic-cli repository, you install a Helm release that covers exactly that one environment and targets exactly one namespace. The chart that does this is called `cma-sandboxes`. You can find its files in the repository at `sandboxes/kubernetes/chart`, and the mapping to remember is one release, one environment, one namespace.